A graduate student loads her lab's single-cell dataset next to a saved reference model, checks how many genes the two share, and finds far fewer than she expected. The scArches reference in the scvi-tools skill of Anthropic's bio-research plugin covers this case. scArches (single-cell architecture surgery) maps new "query" data onto a pre-trained reference model without retraining from scratch, and its workflow marks matching genes to the reference as critical. The overlap check looks like this:

```python
reference_genes = reference_model.adata.var_names
query_genes = adata_query.var_names
common_genes = reference_genes.intersection(query_genes)
print(f"Overlap: {len(common_genes)}")
```

The troubleshooting table attributes a gene mismatch to different gene naming. Its fix is to convert the gene IDs between Ensembl IDs and gene symbols, in whichever direction makes the two datasets use the same naming. She converts her query's identifiers to the reference's style and repeats the check.